Nothing is repriced retroactively when a long session finally produces an oversized prompt. If an agent's first twenty requests have prompts of 100,000 tokens or fewer and the twenty-first reaches 103,000, only that twenty-first request pays the higher prices, while the twenty before it stay at what they were billed. Each request is priced on its own under the prompt-length pricing of Claude Haiku 5.5 on the Claude API.